**Where a newcomer reads about the check**

Someone moving an application from Claude Fable 5 to Claude Fable 5.1 meets preserved thinking as the third breaking change of that migration, laid out in three steps. Preserved thinking makes the Claude API verify earlier reasoning against the history it arose from, so edits to sent content need append-only replacements. For an explanation of the check along with the append-only counterpart to every kind of edit, the `/claude-api` subcommand to use is `migrate`.